An operations coordinator at a publishing house, Ingrid, is asked for a table of everyone in the company's Claude organization showing name, address, role and how long each person has been a member. She expects to reconstruct the join dates from old onboarding emails.

The Claude API's List Users endpoint, `GET /v1/organizations/users`, supplies every column. Each member is an `OrganizationUser` object in the response's `data` array:

```json
{
  "id": "user_01WxYzAbCdEfGhJkMnPqRsTu",
  "added_at": "2024-10-30T23:58:27.427722Z",
  "email": "user@example.com",
  "name": "Jane Doe",
  "role": "admin",
  "type": "user"
}
```

The six fields are `type`, which is always `"user"`, then `id`, `email`, `name`, `role` and `added_at`. That last one is an RFC 3339 datetime string recording when the user joined the organization, so Ingrid can calculate membership length from it.